**How do I cap what a workflow run can spend?**

*A run is already fanning out over hundreds of documents and I'm nervous. Can I add a limit now?*

Not to that session if it was created without one. In Claude Managed Agents (beta), a session budget caps the session's spend, dynamic workflow runs included, and it has to be set when you create the session. You can't add one to an existing session, so set it at creation next time.

When a session reaches its budget, its runs pause. Runs that the budget paused resume once you raise or remove it. Mind the unit when choosing a figure: `max_list_cost.amount` is in cents, so `"500"` is $5.